# How to Collect or Switch Off OpenTelemetry Spans in the Anthropic.Aws C# Package

Anthropic.Aws is the AWS package of the Anthropic C# SDK. Version 0.6.0, released on 2026-10-14, gave its client native support for OpenTelemetry tracing. In OpenTelemetry, a span is a record of one unit of work, and a tracer provider is the object in an application that decides which named sources of spans it listens to.

## Collecting the SDK's spans

1. Confirm that the project references Anthropic.Aws 0.6.0 or later, since native tracing arrived in that release.
2. Find the code where the application configures its tracer provider.
3. Add the SDK's source to that provider, using this exact name, including the trailing asterisk:

```text
com.anthropic.sdk.csharp*
```

Adding that source is the step that delivers the C# SDK's spans to the application.

## Turning tracing off

Two switches disable the feature, and either one is enough. The first lives in code. Initialize the client with this setting:

```csharp
OpenTelemetry = false
```

The second lives outside the code, as an environment variable:

```bash
export ANTHROPIC_OPEN_TELEMETRY=false
```

The client setting suits a program that should never trace its SDK activity, because the choice is written into the place where the client is created. The variable suits a case where the decision belongs to whoever runs the program, such as a developer who wants tracing off in one shell session without editing C# files.

Note the difference in spelling between the two. The client setting is `OpenTelemetry`, written as one word, while the variable separates the words with underscores: `ANTHROPIC_OPEN_TELEMETRY`.